Get Bundle Plugins and Update Bundle Plugins are the Claude Tag endpoints in Anthropic's beta organization API for the Plugins a Bundle holds.

```
GET  /v1/organizations/claude_tag/bundles/{bundle_id}/plugins
POST /v1/organizations/claude_tag/bundles/{bundle_id}/plugins
```

GET returns the Plugin identifiers, and POST replaces them. The `plugin_ids` field replaces the whole list, null or an empty list clears it, and leaving it out changes nothing. Each Plugin the update adds must be available to the organization, while one the Bundle already holds can always be kept.